# Decision guide: disable a Claude Tag Slack channel or remove it?

An administrator of Claude Tag can set a Slack channel's `enabled` setting to `false`, or can go further and call the beta Claude API endpoint `DELETE /v1/organizations/claude_tag/slack_channels/{id}`. The goal decides which action fits.

**Is the goal to keep Claude out of the channel?** Do not use removal for this. The channel's own `enabled: false` is deleted together with its other settings. The channel then goes back to inheriting, and Claude's next use of it can set it up again with a new identifier. The `enabled: false` value lasts only while the channel has not been removed.

**Is the goal to discard what Claude Tag holds for the channel?** Removal does this. Stored settings and Bundle Targets disappear immediately. Sessions with their transcripts, memory, routines and the artifacts published from the channel are deleted afterward in the background. If anyone still needs one of these items, hold off, because none of them can be brought back.

**Is the goal to clean up Slack?** This endpoint does not help. It changes neither the Slack channel nor its messages.

**Once removal is chosen, disabling comes first.** The API answers 400 with `error.details.error_code` `slack_channel_enabled` whenever `enabled` resolves to `true`, judged by what a read with `include_inherited=true` shows. Setting `enabled` to `false` on the channel clears this check, which protects channels in use from mistaken removal.